**Why app events from Claude Desktop on 3P arrive as JSON over HTTP**

An OpenTelemetry collector that receives telemetry from Claude Desktop on third-party (3P) gets the desktop application's own events over `http/json` in every configuration. That stream, identified as `claude-desktop`, has a fixed transport that an administrator's choice doesn't alter. Code sessions work differently: they use exactly the transport that was configured, whether `http/protobuf`, `http/json`, or `grpc`. The setting that Code sessions follow and the `claude-desktop` stream ignores is `otlpProtocol`.